**Q: Any MCP server with the skills extension supports directory reads, right? My client was going to call it unconditionally.**

That assumption is wrong, and the call has to be gated. `resources/directory/read`, which lists a directory resource's direct children, is optional in SEP-2640 (MCP Skills Extension, created 2026-04-23). The SEP defines one extension-specific setting for it: `directoryRead`, a boolean whose default is `false`. It signals that the server implements the method.

Clients MUST NOT call `resources/directory/read` against a server that has not declared `directoryRead: true`. A server that declares the extension with an empty object has not opted in. Check its capabilities for this first:

```json
{
  "capabilities": {
    "extensions": {
      "io.modelcontextprotocol/skills": {
        "directoryRead": true
      }
    }
  }
}
```